After a week of bargaining, a consulting firm's commercial counsel has secured a limit on what his company can owe. A few pages later, the draft says the firm will cover the client's losses from "any breach." He wonders whether his win survives.

According to the /review-contract skill in the legal plugin of Anthropic's knowledge-work-plugins repository, indemnification for "any breach" is too broad, because it essentially converts the liability cap into uncapped liability. The skill lists three other common indemnification issues he should look for in the same clause: unilateral indemnification for IP infringement when both parties contribute IP, no right to control the defense of claims, and obligations that survive termination indefinitely. The skill assists with legal workflows rather than giving legal advice, and its analysis should be reviewed by qualified legal professionals.